**What a Claude Code fork receives and returns**

A fork, the Claude Code subagent that inherits the conversation so far, has a defined input and output. On the input side, it sees the same system prompt, tools, model, and message history as its parent conversation. On the output side, only its final result comes back. The tool calls that the fork makes along the way stay out of the parent conversation.